Before her department adopts any new integration, Elena, an engineering manager at a publishing house, writes a one-paragraph summary of how far it reaches. This time she needs to know how much of a Retool workspace Claude could touch.

The Claude marketplace listing for the Retool plugin gives her the inventory: 23 tools, every one named with the prefix `retool_`. Sorted by what their names refer to, they cover eight areas:

- resources: 4 tools
- apps: 3 tools
- workflows: 3 tools
- users: 2 tools
- user invites: 6 tools
- folders: 2 tools
- environments: 2 tools
- the organization: 1 tool

Elena notes that many names begin with "list" or "get" after the prefix, such as `retool_list_apps`. Others name changes, such as `retool_create_user_invite` and `retool_delete_workflow`, so her summary records that the tool list includes creation and deletion as well as lookups.